Leila designs a notification feature on top of MCP. She has two open questions: what it means for a client to sign up for updates, and what a particular connection type promises about getting those updates through. She would like one group to answer both.

MCP governance splits them. The Tasks and Events WG owns Tasks and durable execution, plus event callbacks, subscriptions and application-level delivery semantics, so her first question goes there. The MCP Transports Working Group owns binding-specific carriage and guarantees, meaning how a given transport binding carries messages and what it promises, so her second question belongs to Transports.

The two groups coordinate where Tasks and durable execution depend on multi-round-trip requests, request association, stateless operation or binding behavior. If Leila's design relies on Tasks in one of those ways, both groups have a part in it.